**Review comments on an EFS rollout plan**

The plan under review comes from a company that serves Claude to customers and wants to offer them Enterprise Frontier Safeguards (EFS), under which safety data goes to a bucket held by the company or the customer. Its product is promptable: end users send open-ended prompts and get open-ended output. The company intends to hold the key and bucket.

> "EFS is generally available and covers every model."

Please correct this. For customer traffic EFS is in beta, on select models. The list depends on the platform. On Amazon Bedrock (bedrock-runtime) and Claude Models on Google Cloud (Google managed), it is Claude Fable 5.2, Claude Fable 5.1 and Claude Fable 5.

> "We'll run the same setup steps everywhere."

The main steps cover Claude Platform. Amazon Bedrock has steps of its own, and so does Claude Models on Google Cloud (Google managed). Claude Platform on AWS and Claude Models on Google Cloud (Anthropic managed) both use "Setup on other platforms". Anywhere else that EFS can be offered, go to the cloud provider's account team.

> "One user profile will cover the whole application."

That path is for non-promptable offerings. A user profile is the API record that separates one customer's or application's requests from the rest. With a promptable product and the key and bucket in your hands, every customer must be eligible, and each is onboarded by getting their profile approved.

> "Organization setup gets repeated for each customer."

Accepting the terms, connecting your bucket and creating workspaces is a setup you do once.